**Q: We're Medidata customers, so I assumed our whole team could get enrollment predictions for trial sites through Claude. A colleague says we can't. Who's right?**

Your colleague may be right, depending on your subscription. The predictions come from Site Ranking, the service in Claude's Medidata connector that helps predict which clinical trial sites align with your enrollment goals during protocol or study planning. Being a Medidata platform user is not enough to use it.

Site Ranking is limited to subscribed customers of Medidata's Intelligent Trials/Study Feasibility application. A second condition also applies: your subscription access must match any queries you make. If your organization lacks that subscription, you can still use the connector's other service, Platform Help, which is open to all Medidata platform users.